# Worked example: a remote MCP server in Claude Code, from add to removal

Priya wants Claude Code to reach a service through its Model Context Protocol (MCP) server. The setup page lists `https://mcp.example.com/mcp`. A URL means the server is remote, and the page doesn't mention SSE, so she uses the HTTP transport:

```bash
claude mcp add --transport http example https://mcp.example.com/mcp
```

Had the page supplied an API key header, she would have appended it, for example `--header "X-API-Key: your-key-here"`. Had it described an SSE endpoint, she would have followed the SSE setup.

The command prints an `Added ...` line. That line confirms the configuration was written, and it doesn't prove a connection. A write problem would have produced a `was not saved` or `may not have been saved` message instead. To check the connection, she runs:

```bash
claude mcp get example
```

She also runs `claude mcp list`, which prints a health status beside each server it lists, such as `✔ Connected`, `! Needs authentication`, or `✘ Failed to connect`. An older server of hers shows `✘ Failed to connect`. The list command itself worked, and Claude Code just couldn't connect to that one server.

Months later Priya retires `example`, which has been using OAuth. Removing a remote server deletes the OAuth tokens and client registration that Claude Code stored for it, but it doesn't revoke the tokens at the authorization server that issued them. She wants them revoked, so she logs out first:

```bash
claude mcp logout example
claude mcp remove example
```

The logout step revokes tokens only where the authorization server supports revocation.